**Which options belong to which web tool in Claude Managed Agents? I keep mixing them up.**

Each `web_search` or `web_fetch` entry in the agent toolset's `configs` takes `enabled` and `permission_policy`. Four further settings exist, and only two of them are shared:

- Both tools: `allowed_domains` (the only hosts the tool can reach) and `blocked_domains` (hosts it cannot reach). An entry may set one of these, not both.
- `web_search` alone: `user_location`, which localizes search results.
- `web_fetch` alone: `max_content_tokens`, which caps how much fetched page content enters the context.

One way to remember the split is that location shapes what a search returns, while the token cap concerns the page that a fetch retrieves.